Elif writes Python services in PyCharm and keeps copying highlighted code into another window to ask an AI assistant about it. Her colleagues on IntelliJ IDEA and WebStorm do the same, then compare the suggested changes by eye.

The Claude Code JetBrains plugin removes that copying. It works in IntelliJ IDEA, PyCharm, WebStorm, and other JetBrains IDEs, and it offers interactive diff viewing and selection context sharing. Elif installs the Claude Code plugin from the JetBrains Marketplace and then restarts her IDE. One prerequisite is easy to miss: the plugin requires the Claude Code CLI, which is installed separately, so the plugin alone is not enough. She can confirm that the CLI is present by running `claude --version` in a terminal. JetBrains supports a Claude subscription, an Anthropic Console account, or third-party providers.